**Headers for a Claude Tag Bundle update**

A curl request that edits a Claude Tag Bundle, one of Claude's named sets of access in Slack, can carry four headers: a JSON content type, version `2026-10-21`, the beta value `experimental-claude-tag-2026-10-21`, and bearer authorization. Combined with the Bundle's URL and a JSON body, they form a call to the Claude API's beta Update Bundle endpoint:

```bash
curl https://api.anthropic.com/v1/organizations/claude_tag/bundles/$BUNDLE_ID \
    -H 'Content-Type: application/json' \
    -H 'anthropic-version: 2026-10-21' \
    -H 'anthropic-beta: experimental-claude-tag-2026-10-21' \
    -H "Authorization: Bearer $ANTHROPIC_API_KEY" \
    -d '{}'
```